**Q: After the initial Claude login, is there any way to check weeks later that the user's access is still valid? I'd assumed the first ID token was all I'd ever get.**

You can get more. In Sign in with Claude (currently in beta), ask for offline access as part of the sign-in. That lets your app obtain new ID tokens later, and one use is checking that the user's access hasn't ended.

A sign-in that includes offline access creates what's called a sign-in connection. Either side can end that connection: you as the developer, or the user.